A security analyst at a transport agency is building a dashboard of who logs in to Claude and wants each row tied to a real colleague. The Claude for Government Compliance API, a read-only feed of administrative audit events, supplies this in each event's `actor` object. When one of the agency's own users performs an action, `actor.user_id` and `actor.email_address` name that person, and sign-in events are included:

```json
"actor": {
  "type": "user_actor",
  "user_id": "usr_00000000-0000-0000-0000-000000000000",
  "email_address": "person@agency.example.com"
}
```

Some rows will have no name to show. Actions taken by Anthropic personnel or automated systems, such as initial provisioning, arrive with the actor type `anthropic_actor` and carry no individual identity. That omission is by design, so the dashboard should label those rows as Anthropic activity and not treat them as broken records.